`claude-opus-4-8`, `claude-opus-4-7`, `claude-opus-4-6`, `claude-sonnet-4-6` and `claude-haiku-4-5-20251001` are the Claude 4-generation models with Active status, meaning fully supported and recommended. Their tentative retirement dates are all "not sooner than": May 28, 2027 for `claude-opus-4-8`, April 16, 2027 for `claude-opus-4-7`, February 5, 2027 for `claude-opus-4-6`, February 17, 2027 for `claude-sonnet-4-6`, and October 15, 2026 for `claude-haiku-4-5-20251001`. Anthropic-operated platforms such as the Claude API follow these dates, and partner-operated platforms set their own.